A team lead is writing onboarding notes for developers who use a mix of terminals. She wants to tell them whether the habit they have from chat apps, holding Shift while pressing Enter to start a new line, carries over to the Claude Code CLI.

For several terminals the answer is yes, with nothing to configure. Shift+Enter inserts a newline in Claude Code without setup in Ghostty, Kitty, iTerm2, WezTerm, Warp, and Windows Terminal 1.25 or later. The version matters for Windows Terminal: releases before 1.25 don't offer it.

Her notes need one exception. A developer who runs Claude Code inside tmux also needs tmux configuration before Shift+Enter works. Until that is in place, Ctrl+J, or `\` followed by Enter, adds a line break in every terminal.